During a code review at a shipping company, Gustavo notices that the team's existing Model Context Protocol (MCP) server sends diagnostic messages to clients but never announces that it does so. Its list of capabilities, the features that a server declares it supports, says nothing about them.

That is a conformance gap in MCP Logging. A server that emits log message notifications (`notifications/message`) MUST declare the `logging` capability. The value is an empty object:

```json
{
  "capabilities": {
    "logging": {}
  }
}
```

Adding that entry fixes the gap for as long as the server keeps sending these notifications. Gustavo should also flag in the review that Logging is deprecated as of protocol version `2026-07-28`. Existing implementations SHOULD migrate to `stderr` logging for stdio transports or to OpenTelemetry for structured observability, and new implementations SHOULD NOT adopt the feature.